**How do I get a `secret_name` back? It's held by an old credential in my Claude Managed Agents vault, and I want a fresh credential under the same name.**

Archive the old credential:

```
POST /v1/vaults/{id}/credentials/{cred_id}/archive
```

Each credential in a vault has a key, either `secret_name` or, for MCP credentials, `mcp_server_url`. Archiving purges the secret payload and frees that key, after which you can create the replacement with the same value. The same move works when an MCP server URL is the key you want to reuse. If all you need is a new secret value, that can be updated in place; structural fields such as the key, `token_endpoint` and `client_id` are locked after creation and call for archive-and-recreate. Vaults are in beta.